Forcing a tool call is allowed on Claude Fable 5 and is an error on Claude Fable 5.2. A request to the newer model that demands some tool, or one named tool, fails with a 400 `invalid_request_error`, even when it is sent only to count tokens. Forbidding tools for a turn remains valid with `{"type": "none"}`, and `auto` remains valid too. The values to remove during migration are `{type: "any"}` and `{type: "tool", name: "..."}` in the `tool_choice` parameter.